Halfway through answering a supplier's email, Aisha, a purchasing officer, gets an error from Claude. Her company runs the add-in on its own AWS account, and she wonders whether she has to wait for IT.

She can try something herself. Her connection is Bedrock direct, in which the add-in calls Amazon Bedrock without an intermediary. On Bedrock direct, on Vertex AI direct, and on LLM gateways that use `gateway_api_format: bedrock` or `vertex`, the add-in uses a built-in model list, so Claude for Outlook shows the model menu at the bottom of the chat pane.

When the selected model fails, Aisha chooses another in that menu and sends her message again. If every model fails, IT has to confirm that at least one of them is enabled in the account or project serving the requests and, on a gateway, that its ID is routed.